"Guardrails you can trust" is a topic in Anthropic's "Claude Code: Advanced" workshop, a 90-minute session for people who use Claude Code every day. It covers two Claude Code features: permission modes and hooks. Anthropic describes them as enforcing a user's rules deterministically, with the aim that the user can give Claude more autonomy.